**Stale timestamps and commit SHAs after resuming a session**

An outdated commit SHA or timestamp in a resumed Claude Code session can come from hook context that was recorded earlier. Text injected by mid-session events like `UserPromptSubmit` and `PostToolUse` lives in the transcript, and resuming with `--continue` or `--resume` plays it back without executing those hooks again. One event fires anew on resume and can supply current values, reporting `source` as `"resume"` (or `"fork"` with `--fork-session`). That event is `SessionStart`.